**Bug hunt: three defects planted in a Streamlit front end for a Claude chatbot (Python)**

The fragment below is a damaged copy of the chat interface from Anthropic's customer support agent guide. `ChatBot` is the class that calls the Claude API through the Anthropic Python SDK, and `st.session_state.messages` is the conversation list that it sends. Find three faults before reading on.

```python
st.session_state.messages = [
    {"role": "user", "content": TASK_SPECIFIC_INSTRUCTIONS},
    {"role": "assistant", "content": "Understood"},
]
chatbot = ChatBot(st.session_state)

for message in st.session_state.messages:
    with st.chat_message(message["role"]):
        st.markdown(message["content"])
```

**Fault 1: the guard is missing.** The two opening messages should be stored only under `if "messages" not in st.session_state:`. Without that test, the assignment overwrites any existing conversation whenever it executes. The pair itself is correct: `TASK_SPECIFIC_INSTRUCTIONS`, imported from `config`, reaches Claude as the first `user` turn, and `"Understood"` is the `assistant` reply.

**Fault 2: the slice is missing.** Looping over the entire list shows customers the task instructions and the acknowledgment. Iterating over `st.session_state.messages[2:]` leaves both out.

**Fault 3: the type check is missing.** Tool use blocks sit in the same list, and their content is not a string. Wrapping the rendering in `if isinstance(message["content"], str):` ignores them.

The code that follows the loop in the working app handles a fresh message and needs no repair:

```python
if user_msg := st.chat_input("Type your message here..."):
    st.chat_message("user").markdown(user_msg)

    with st.chat_message("assistant"):
        with st.spinner("Eva is thinking..."):
            response_placeholder = st.empty()
            full_response = chatbot.process_user_input(user_msg)
            response_placeholder.markdown(full_response)
```

It echoes what the customer typed, shows a spinner in the assistant's chat message, and fills an empty placeholder once `process_user_input` returns the reply.